How long should a developer keep rewriting the prompt of a Claude-powered invoice-data extractor before admitting that rewrites have stopped working? She has made two sensible fixes in a row, and both times the test score rose by a sliver that repeat runs could just as well have produced.

The Claude API hill-climbing workflow (`/claude-api hillclimb`) gives a specific sign of a stall: two or three consecutive rounds in which the test score has not cleared the noise band, even though the changes should have helped. The noise band is the range within which a difference in scores cannot be told from run-to-run fluctuation. Her two rounds fit that description. The workflow's remedy is to stop iterating on content and devote one round to categorizing the remaining failures by root cause, so that each group gets the fix it needs.